`option.WithFederationTokenProvider()` is how the Anthropic Go SDK receives the identity token, such as a Microsoft Entra token, for Workload Identity Federation. Once it is supplied, the SDK exchanges the token for an Anthropic access token and handles refreshes. Each of the other Anthropic SDKs has the same option under its own name:

| SDK | Name |
| --- | --- |
| Java | `IdentityTokenConfig` |
| Rust | `.identity_token()` |
| C# | `IdentityTokenProvider` |
| PHP | `identityProvider` |
| TypeScript | `identityTokenProvider` |
| Python | `identity_token_provider` |